**What's the right way to drain before upgrading self-hosted Claude Managed Agents? One long session usually refuses to wrap up.**

Stop your clients from sending messages first. Then, in a terminal that points to your server, repeat this command until no session is running:

```bash
ant beta:sessions list --status running
```

For the session that doesn't finish, interrupt the agent.

There's one more step if you run workers outside the sandbox chart (Kubernetes) or outside the stack (Docker Compose). Stop each of those workers' sessions gracefully, and send the requests to your own server, not to `api.anthropic.com`. Wait until no work item is in the `stopping` state before you move on to stopping sandboxes.